**Carrying reasoning through a multi-step Claude task**

Some jobs need Claude to consider a tool's result before choosing the next call, and to hold on to that reasoning when a new turn begins. An inventory assistant on the Claude API fits this description. To pace the whole job, a task budget tells Claude how many tokens the agent loop has, as a target and not a cap. Removing earlier blocks with thinking block clearing makes Claude lose that reasoning. How much earlier reasoning stays in the context varies by Claude model. A developer builds this kind of agent by using two features together: thinking and tool use.